A developer building an agent on the Claude API may prefer not to pick a number of thinking tokens and adjust it by hand. If the goal is to let Claude judge, request by request, whether to think and how deeply, the feature that fits is adaptive thinking. Sending `thinking: {type: "adaptive"}` enables it, and no thinking budget is left to tune afterward.